# Code review: a provisioning job for Claude Tag Slack channels

The job under review calls the Claude API's beta Set Up Slack Channel endpoint, `POST /v1/organizations/claude_tag/slack_channels`, with this body for every newly created Slack channel:

```json
{
  "slack": { "channel_id": "C0456EFGH", "workspace_id": "T0123ABCD" },
  "settings": { "reply_mode": { "type": "thread" } }
}
```

**`thread` does not suit a brand-new channel.** This reply mode gives every new top-level message its own threaded reply from Claude, but it is available only where it is enabled for the channel and only once Claude has been used there. `always_awake`, which is `automatic` without Claude pausing on its own, also has to be enabled for the channel. Consider `mention_only` (replies only to @-mentions) or `automatic` (reads along, joins in when it can help, pauses in quiet or busy channels).

**An error does not mean that nothing happened.** The job logs any refusal as "channel not set up". Setup and applying `settings` are separate steps. When the second is refused, the response is that refusal, yet the channel remains set up with every setting unset. Record the identifier from the error's `details.slack_channel_id`.

**The existence check can go.** The job skips channels that it believes are already set up. The endpoint returns the existing channel whether it was set up in claude.ai, by Claude's first use or by a previous request, so repeating the call is safe.

**The reset path is wrong.** It sends `"reply_mode": null` to restore defaults. A channel that stores a mode refuses null, and a channel that stores none ignores it. A stored mode can only be changed, so send `{"type": "automatic"}` for the default behavior.